A password or API key written in a user's data becomes readable to whoever gets hold of the file that carries that data to a new device, because the file has no encryption. It should stay private, travel only by a method the organization permits, and be deleted in all its copies once it has served its purpose. The file in question is the zip produced by an export from Claude Desktop on third-party (3P).